Reading a direct web search response from the Claude Messages API top to bottom follows the order of the work. Claude may first say that it will search, in a plain `text` block. The query appears next, as `input.query` of a `server_tool_use` block whose `name` is `web_search` and whose ID begins with `srvtoolu_`. The pages found come third: `web_search_result` items inside a `web_search_tool_result` block, tied to the call by `tool_use_id`. The answer is last, and the `text` blocks that draw on sources include `citations`.

```json
{
  "type": "server_tool_use",
  "id": "srvtoolu_xyz789",
  "name": "web_search",
  "input": {"query": "latest quantum computing breakthroughs 2025"}
}
```